**LogD and pKa in the Inductive Bio plugin for Claude: what are they, and why those two?**

LogD is a measure of lipophilicity, and pKa describes acid/base ionization. Both are physicochemical properties of a molecule, and they are the properties whose models Inductive Bio makes available through its MCP server in the Claude marketplace. As for why they matter, Inductive Bio's listing calls them "key drivers of solubility and permeability." A scientist weighing whether a compound will be soluble or permeable enough would therefore, by the listing's account, be looking at two of the properties behind those outcomes.